**Is the work secret optional?**

*We already give the item handler our environment key, so `work.secret` seems redundant. Can I drop it from our Claude Managed Agents self-hosted worker's drain loop to shorten the call?*

Leave it in. The secret on a work item is a per-session credential that lets the worker mount the session's memory stores. Without it, sessions that have memory stores fail at claim time, so always pass it through to the item handler. The argument is spelled differently per SDK:

| SDK | Handler | Argument |
|---|---|---|
| Python | `handle_item` | `work_secret=work.secret` |
| TypeScript | `handleItem` | `workSecret: work.secret` |
| Go | `HandleItem` | `WorkSecret: item.Secret` |

In Go, the field belongs to `environments.HandleItemOptions`. Never log the value.